**Decision guide: foreground or background for the hill-climbing eval?**

The `/claude-api hillclimb` loop re-runs an eval of a Claude-powered app every round, and a run may take minutes or hours. How to launch it depends on the kind of session.

| Session | How to run the eval | Reason |
|---|---|---|
| Interactive | Background: one `Bash` call with `run_in_background: true` | The conversation stays free, and a notification arrives on exit |
| SDK session that stays open | Background, exactly as in an interactive session | The session remains open |
| One-shot headless `-p` run | Foreground | Background work is stopped when the run ends |

The last row is the trap. Copying the interactive pattern into a one-shot `-p` invocation leaves the eval exposed to being stopped as soon as that invocation finishes.

In either background case, launch the eval command directly. A subagent wrapper is the wrong tool, and the analyzer is the only subagent the loop uses.

Two further questions come up with background runs. The first is whether anyone will be watching. If a round is unattended, a permission prompt can hold it up with no one to answer, so the user should see the exact runner command and allow it for the session before the first such round.

The second is how to report status. The eval scaffold's runner prints a line shaped like `k/N done ... ~Ns left` every 30 seconds and mirrors it to `vN/progress.txt` in the round's directory. When the user asks how the run is going, the agent answers from that line, in one line.